`enduser.id` is a resource attribute in Cowork's OpenTelemetry export that holds the signed-in user's identity. It exists only on third-party deployments, and the `endUserAttribution` setting controls it. On those deployments `user.email` is absent from events, so `enduser.id` is how the export identifies users. First-party deployments work differently: they include `user.email` in event attributes and do not send `enduser.id`.